**Q: I assumed Claude Code's built-in safety check for Auto mode would always be there as a fallback on our gateway setup. Is that right?**

No, it has an end date. Claude Code's built-in Auto mode safety check is temporary and stops on February 16, 2027, at 10 AM Pacific Time, which is 18:00 UTC. The cutoff applies to all organizations, and it covers Code sessions, tasks, and scheduled tasks alike. From that moment, Auto mode in Claude Desktop on an LLM gateway depends on the review done by the model provider behind the gateway, so any gateway preparation needs to be finished before then.